"Automatically approve" is the default mode of the Cowork side panel in Claude in Chrome. In this mode Claude keeps working without interruption and stops only when an action requires the user's approval. The Cowork side panel is the version that runs as a Claude Cowork session, found on Pro, Max, Ultra, and Team plans and on Enterprise plans where an admin has enabled it.